**Q: Claude Code says "Two Claude Code config files exist". I assumed `~/.claude.json` is always the one it reads. Isn't it?**

Not when this message appears. It opens by telling you which file won:

```text
Two Claude Code config files exist: this run uses /home/you/.claude/.config.json, not /home/you/.claude.json.
```

Claude Code is running on the first file named, `~/.claude/.config.json`. That `.config.json` is an older name for `.claude.json`. Whatever is stored in the second file, `~/.claude.json`, currently has no effect. The message continues until only one of the two remains. To get there, work out which file holds your setup, update every host if several share the home directory, stop Claude Code everywhere, and move the unwanted file aside instead of deleting it.